The `read` tool of the `agent_toolset_20260401` toolset in Anthropic's beta Managed Agents API reads a file's contents. Its `file_path` input is a string giving the path of the file to read. That path is taken relative to the runner's working directory, and an absolute path is accepted only when the runner permits it.

```json
{
  "file_path": "src/main.go"
}
```